**Claude Opus 5 and Claude Fable 5 given newer thinking blocks**

Claude Opus 5 and Claude Fable 5 cannot read `thinking` blocks from Claude Fable 5.1. The Claude API leaves such blocks out of that single call and does not bill their tokens. The client's `messages` array is untouched, so the blocks remain in the history. As of 2026-09-03, this produced no 400 with `prefix_mismatch_behavior` set to `"error"` or to `"drop_block"`.